**Q: As a data scientist, I'm curious: I assumed Kodif went straight to large language models and never tried conventional machine learning. Is that right?**

That isn't right. Kodif, the customer support automation platform, ran early experiments with traditional machine learning, and Anthropic's case study says they exposed the limits of that approach. In one case, two PhD data scientists spent a month building a system to classify support tickets. Claude could match or exceed that system with minimal engineering effort. The case study reports this as a single example and does not say which Claude version was compared. The one model it names is Claude 3.5 Sonnet, which Kodif's CEO praised for accuracy.